**Who must be allowed to do what: permissions behind a scheduled run on AWS**

Three parties are involved when a Claude Managed Agents scheduled deployment runs on Claude Platform on AWS, where the feature is in beta (beta header `managed-agents-2026-04-01`). Each has its own grant, and it helps to review them separately.

**The service that assumes the role.** Each run creates its session as an IAM role in your AWS account. The role's trust policy has to let the service principal `aws-external-anthropic.amazonaws.com` call two actions:

- `sts:AssumeRole`
- `sts:SetSourceIdentity`

**The role itself.** Its permissions must allow three actions:

- `aws-external-anthropic:CreateSession`
- `sts:GetWebIdentityToken`
- `sts:TagGetWebIdentityToken`

**The principal that creates the agent.** The role is linked to the agent through the `execution_identity` field, whose value looks like this:

```json
{"type": "aws_role", "role_arn": "arn:aws:iam::123456789012:role/example-role"}
```

Whichever IAM principal sets this field needs `iam:PassRole` on the named role, and the role must be in the same AWS account. Attaching a managed policy does not cover this step, because no managed policy grants `iam:PassRole`.

A reviewer should also confirm that the agent carries `execution_identity` at all. Without it, creating the deployment returns a 400 error.

These role requirements apply to Claude Platform on AWS. Scheduled deployments are also in beta on two other platforms: the Claude API and Claude Models on Google Cloud (Anthropic managed).